Only a prospect ID is needed in the path to look up a prospect in the Zoom Auto Dialer API: the call is `GET /dialer/prospects/{prospectId}`, operation ID `GetProspectbyID`. Changing or removing that prospect also requires the ID of its call list, because both actions use `/dialer/call-lists/{callListId}/prospects/{prospectId}`. On that longer path, the Zoom plugin's Auto Dialer reference for Claude lists PATCH as `UpdateProspect` and DELETE as `DeleteProspect`.